"Why does fixing one broken link start five helper agents?" asks the maintainer of a documentation-site agent during a test run on Claude Fable 5.2. She searched the system prompt and found no line about handing off work.

The helpers are subagents, and the system prompt is only one place where a standing instruction to delegate can sit. Such lines can also live in skills and in agent files. In her project, an old skill file says to split every job among helpers.

Before migrating to Claude Fable 5.2, read all three: system prompts, skills, and agent files. If the model delegates too much in testing, remove the delegation lines you no longer need. Subagents can account for a large part of what a session costs, and those lines are the first thing to review, ahead of rewriting the subagent tool's description.